**Q: Our team keeps a review checklist in markdown. Can the Vouch plugin grade a document against it, and what would we get back?**

It can, through vouch-witness. This Vouch component evaluates a target document against a markdown checklist and produces what the plugin calls a witness report. The report has three parts: a pass/fail result for each section, a severity-weighted score, and follow-up questions. Those follow-up questions are sourced from the markdown. Teams starting a new vouch project can also have vouch-init, the plugin's scaffolding component, produce an optional checklist.md witness template.